**Q: I assumed my Claude agent's long reasoning was what ate the context window. Should I be trimming that first?**

Measure before you trim, because tool output may be the real bulk. In the baseline run of the Claude Cookbook's context engineering notebook (March 20, 2026), a research agent with no context management ended at 335,279 tokens. The split was:

- File-read tool results: about 322,946 tokens in 8 blocks, 96.3%
- Tool-call records (the inputs of `tool_use` blocks): about 6,287 tokens, 1.9%
- Agent reasoning text: about 5,660 tokens, 1.7%
- User/task prompts: about 357 tokens, 0.1%

These per-category numbers were character-based estimates scaled to the API-reported total. Reasoning was under 2% of that window, so cutting it would have freed very little. Tool-result clearing, which drops old re-fetchable results, targets the category that dominated.